**Nobody necessarily "accessed" anything in a `cmek_preserve` event, so why does it have `accessed_at`?**

The field is there because Access Transparency's two event types on the Compliance API Activity Feed share the same fields, and its meaning follows the type. On `anthropic_access`, `accessed_at` is when the human access occurred. On `cmek_preserve`, which records Anthropic keeping content beyond the standard retention window, it is when the content was preserved. `created_at` is the time Anthropic recorded the event.

```json
{
  "type": "cmek_preserve",
  "created_at": "2026-07-02T09:41:53.204118Z",
  "accessed_at": "2026-07-02T09:41:50.118764Z"
}
```

In this excerpt, preservation happened at 09:41:50 and Anthropic recorded it about three seconds later.